**`messages` up to the current model call: included and excluded content**

The transcript in an Inference hooks prompt frame's `messages` array covers the conversation up to the current model call. It holds message text, tool calls with their results, extracted attachment text, and prior turns. Four things are always left out: system prompts, tool definitions, Claude's hidden reasoning, and raw file bytes. Among the frames that Anthropic sends to a Claude Enterprise organization's AI security server, the file frame is the only one able to hold a file's bytes.